A newsletter platform's developer restricts their agent's environment to a single host, the email delivery service. They consider the job done and skip approvals, leaving the agent with a credential that can send to every subscriber list.

Security limits in Claude Managed Agents (beta) do not replace each other. Limiting the environment's hosts controls which hosts can be reached. It does not stop the agent from using a credential on a host you allowed. The email service is allowed, so a script the agent was tricked into running could still use the key there.

The developer needs several limits together. Keep limited networking, store the credential in a vault so that the secret stays outside the sandbox, and require approvals for risky actions such as bulk sends. Then narrow the key's permissions at the email service, because Managed Agents settings do not limit them.